**`systemMessage` in Claude Code hook JSON output**

`systemMessage` is a universal field in a Claude Code hook's JSON output that holds a warning message shown to the user. It has no default. In Agent SDK output and in `--output-format stream-json` output, the message can arrive as an `SDKInformationalMessage`. Every event accepts the field, although some events discard it or deliver it somewhere other than the transcript, and the string is capped at 10,000 characters.